Around 10% versus about 30%: these are two results on the hardest subset of the coding benchmark that Cognition, the company behind Devin, built for grading models and calls Frontier Code. Both figures are approximate and were reported on claude.com on July 10, 2026. The lower score belonged to the prior Opus model, and the higher one was earned by Claude Fable 5.